**Filling a vault with Alice's Slack credential (Managed Agents, Ruby)**

Creating a vault and adding a credential to it are separate calls in Claude Managed Agents (beta). A vault holds credentials for MCP servers, and each one is added by pointing at the vault's ID, giving a readable label and supplying an `auth` hash. The Ruby SDK does this through `client.beta.vaults.credentials.create`. Write `vault.id` before any keyword argument, since the vault ID is positional in this call.

```ruby
# slack_auth is a hash with type: "mcp_oauth" and the token fields
credential = client.beta.vaults.credentials.create(
  vault.id,
  display_name: "Alice's Slack",
  auth: slack_auth
)
```